Either your Anthropic account team or Anthropic support should know every Anthropic access program that your organizations use, because a conflict is possible. Some of these programs can't be held together with the Enterprise Frontier Safeguards (EFS) beta on Claude Platform on AWS. One program is confirmed to work in combination with EFS, and that is the Cyber Verification Program.